`injection failed` is an error that Claude reports in Claude Tag when a federated AWS role, Google Cloud identity, or authorization server connection can't be used for a request. If it appears in a new channel while the same request works elsewhere, or if a gateway or Google API returns 401 or 403 there, a common cause is a rule that lists exact subjects, the identity-token values that identify agents. A trust policy, attribute condition, IAM grant, VPC Service Controls rule, gateway, or authorization server written that way refuses each new agent until its subject is added.